**Deprecated `id` field in the Delete Invite response**

`id` is a deprecated string field in the response of Delete Invite, the Claude API's beta organization endpoint for deleting a pending invite (`DELETE /v1/organizations/invites/{invite_id}`). It holds the ID of the Invite. Use the `invite_id` field instead. Switching from one to the other loses nothing, because `id` always has the same value as `invite_id`.